**`user.tool_confirmation` event (Claude Managed Agents)**

`user.tool_confirmation` is the event a client sends to decide a tool call that has paused for approval in a Claude Managed Agents session. Its `tool_use_id` field holds the ID of the tool-use event being answered, and `result` is either `"allow"` or `"deny"`. In the Python SDK it goes through the beta sessions API; `call` below is the tool-use event and `approved` is the user's answer.

```python
sessions = AsyncAnthropic(max_retries=10).beta.sessions

await sessions.events.send(session.id, events=[{
    "type": "user.tool_confirmation",
    "tool_use_id": call.id,
    "result": "allow" if approved else "deny",
}])
```